A new session browser has nothing to show until some conversations have taken place. To get data for it, a developer first runs a few conversations with the Claude Agent SDK's `query()` function or with the Claude Code CLI, since both write transcripts to disk. Only then do the SDK's session management functions, such as `list_sessions()` in Python's `claude-agent-sdk` 0.1.51 or newer, have files to read.